**`apps.chat.projects.list` versus `projects.list` (Anthropic TypeScript SDK, beta)**

`client.beta.organization.analytics.apps.chat.projects.list({ ...params })` requests GET /v1/organizations/analytics/apps/chat/projects and returns `BetaAnalyticsProjectActivitiesPageCursor`. The shorter `client.beta.organization.analytics.projects.list({ ...params })` is a different method: it requests GET /v1/organizations/analytics/projects and returns `BetaAnalyticsSessionProjectActivitiesPageCursor`. Both are beta analytics methods in the Anthropic TypeScript SDK, and they differ in path as well as in return type.

```ts
client.beta.organization.analytics.apps.chat.projects.list({ ...params })
// -> BetaAnalyticsProjectActivitiesPageCursor
client.beta.organization.analytics.projects.list({ ...params })
// -> BetaAnalyticsSessionProjectActivitiesPageCursor
```